**`claude-api-key`**

`claude-api-key` is the only required input of the claude-code-security-review GitHub Action. It holds an Anthropic Claude API key for the security analysis and has no default value. The key needs to be enabled for both the Claude API and Claude Code usage. In the Quick Start it is read from a secret:

```yaml
      - uses: anthropics/claude-code-security-review@main
        with:
          claude-api-key: ${{ secrets.CLAUDE_API_KEY }}
```